**How to replace an MCP tunnel marked "This is a beta tunnel"**

In Claude Enterprise, a tunnel with this banner runs Helm chart 2 (or earlier) or the research preview's Docker Compose file. It can't be upgraded in place, so a second tunnel takes over from it. Leave the old install's chart untouched throughout, because Argo CD and `helm template` have nothing that stops chart 3 from replacing the old install.

1. **Set up a new tunnel.** Follow the Helm or Docker Compose setup next to the old install, through the test tool call. Substitute `mcp-tunnel-3` for `mcp-tunnel` in every step and command for the new install only, and give its files a separate directory.
2. **Add the new connectors.** The new tunnel has a new domain, so each connector gets a new URL. An Owner adds any connector that wasn't added during setup.
3. **Move members.** Ask them to connect again.
4. **Remove the old connectors.** Once members have connected, an Owner removes each custom connector for the old domain in **Organization settings > Connectors**.
5. **Stop the old install**, using its own name (`mcp-tunnel` by default). A removal command that names `mcp-tunnel-3`, or that runs in its directory, hits the new install.
6. **Archive the old tunnel.**
7. **Delete the old credentials.**

The old tunnel has to stay healthy until it has been replaced. Its server certificate expires after 90 days, so confirm that renewal still runs on Helm or Docker Compose during the transition.